Before every release, Tomasz runs a row of his own short routines in Claude Code: lint notes, changelog, version check and several more. Each is a skill, a `SKILL.md` instruction file invoked with a slash. He tried putting seven of them at the front of one terminal message, and the last one behaved like plain text.

Skill stacking at the Claude Code terminal prompt has a ceiling. The first skill is expanded along with up to five more, six in total. Expansion also halts at the first token that isn't an inline user-invocable skill, such as an ordinary word or a version number. That token, together with everything after it, is handed to every expanded skill as argument text.

Tomasz should keep each message to six skills or fewer and put his arguments last. Through `claude -p` or the Agent SDK, only the first skill loads.